# One status, several causes: 404, 409 and 429 on Claude Tag API changes

A status code from the Claude Tag API (beta, Claude Enterprise organizations only) often has more than one explanation. This field guide covers changes, meaning `POST` and `DELETE` requests, to resources such as a Bundle (IDs starting with `capp_`) and the credentials and domain entries it holds.

| Status | Possible cause | What it means for the caller |
| --- | --- | --- |
| `404` | You sent the same `DELETE` twice | The first one worked, and the repeat did no harm |
| `404` on a credential's ID | A person replaced the secret in claude.ai | The credential ID you stored no longer resolves |
| `409` with `credential_already_exists` | You added a credential that is already there | No duplicate was created |
| `409` with `domain_already_exists` | You added a domain entry that is already there | No duplicate was created |
| `409` conflict error | Another caller changed the same setting or Bundle instructions while your request ran | The two changes overlapped in time |
| `429` | Your organization went over its limit | Wait, then resend |
| `429` while setting up a channel | Slack's own rate limits | Wait, then resend |

Both `429` rows get identical handling: pause for as many seconds as the `retry-after` header gives, and send the request again.

Two situations produce no error at all. Attaching a Bundle a second time answers `200` with the Bundle target that already exists. A competing change that finished before yours began is overwritten, since the last write wins and no request accepts a precondition.

Codes such as `credential_already_exists` are values of `error.details.error_code`, a field that can gain new values at any time. Keep an unfamiliar code as a plain string and let the HTTP status choose the handling.